A new hire at a moving company has to build an autonomous helper that writes quote-estimating scripts. She has run `pip install anthropic` and now wants a map of where the relevant calls are kept.

Her feature is Claude Managed Agents, which is in beta, and the Anthropic Python SDK places its calls under `client.beta`. The client takes two lines:

```python
from anthropic import Anthropic

client = Anthropic()
```

Four groups of calls follow from it:

- `client.beta.agents` is for the agent: model, system prompt and tools.
- `client.beta.environments` is for the environment, which defines the sandbox where the agent runs.
- `client.beta.sessions` is for sessions, the running agent instances.
- `client.beta.sessions.events` is for the messages exchanged with a session.

She will call `create` on each of the first three groups, then `stream` and `send` on the fourth.